Empty-text thinking blocks belong in what a library, proxy or gateway hands back from the Claude API, and so does the `input_transformations` array. On models with preserved thinking, a block with no text is complete, because its `signature` holds the reasoning in encrypted form. Callers are expected to send back each response's whole `content` array in order, these blocks included, so the intermediary should return both items instead of stripping them.